**Account team check before accepting the Platform Zero Data Retention terms**

Your Anthropic account team is the contact to consult before continuing with the Platform Zero Data Retention terms in certain cases. If your company accepted zero data retention (ZDR) terms earlier, or has only non-promptable offerings, these terms might not be needed. If the Verification Portal offers to link your organization to another one, ask before proceeding, because you can't undo a link yourself.